**Where Claude Sonnet 5's saving comes from**

Price per token, not token count, explains why Claude Sonnet 5 came out cheaper than Claude Sonnet 4.6 in Anthropic's upgrade measurements for the Claude Platform. Sonnet 5 used extra tokens on each task, and its lower per-token price more than offset them. The comparison covers a 478-problem subset of the SWE-bench Pro coding benchmark, with both models at their shipped defaults in runs from August 17 to 19, 2026: two runs for Sonnet 5 and one for Sonnet 4.6.